# Troubleshooting: cosign prints only two Verified lines for an MCP tunnel release

**Symptom.** While upgrading a Claude Enterprise MCP tunnel, you run the release verification loop and get `Verified` for the chart and for `tunnel-gateway`, but not for `tunnel-client`.

**What it means.** The loop prints one `Verified` line per artifact, and a release has three: the Helm chart and two images. With fewer than three lines, the release must not be deployed. Verification is the first of five upgrade steps, and no file may change until it passes. The other four steps (rebuilding your own images, preparing the release, applying the change and testing with a tool call) all wait.

**See the failing check.** With cosign 3 or later, run the signature and provenance checks on that artifact alone:

```bash
REF='us-docker.pkg.dev/anthropic-public-registry/images/tunnel-client@<client-digest>'
ID='^https://github\.com/anthropics/(mcp-gateway|tunnel)/\.github/workflows/publish\.yml@refs/heads/main$'
ISSUER=https://token.actions.githubusercontent.com

cosign verify \
  --certificate-identity-regexp "$ID" --certificate-oidc-issuer "$ISSUER" "$REF"
cosign verify-attestation --type slsaprovenance1 \
  --certificate-identity-regexp "$ID" --certificate-oidc-issuer "$ISSUER" "$REF"
```

The same two commands apply to `us-docker.pkg.dev/anthropic-public-registry/charts/tunnel@<chart-digest>` and `us-docker.pkg.dev/anthropic-public-registry/images/tunnel-gateway@<gateway-digest>`.

**Compare your inputs.** The digest should begin with `sha256:` and match the MCP tunnel releases page. That page also gives a new `--certificate-identity-regexp` value if the signing identity changes. Don't swap in a digest from the registry to make the check pass, because older signed releases pass it as well. The "Verification fails" troubleshooting entry for MCP tunnels lists the fixes.

**When it's resolved.** Once all three lines appear, deploy by those digests. If you use a private registry, copy the release there.